**Does `*.example.com` include `example.com`? Wildcards confuse me every time.**

In the `allowed_hosts` list of a Claude Managed Agents (beta) environment, it does not. The wildcard matches every subdomain and excludes the bare domain. A plain `example.com` entry there has the opposite reach: it matches that exact host and misses `www.example.com`.

The `allowed_domains` list on a web tool (`web_search` or `web_fetch`) follows another rule, where one plain entry covers the domain and all its subdomains.

| List | Entry | `example.com` | `www.example.com` |
| --- | --- | --- | --- |
| `allowed_hosts` | `example.com` | Matches | No match |
| `allowed_hosts` | `*.example.com` | No match | Matches |
| `allowed_domains` | `example.com` | Matches | Matches |